`items.state` in the `anthropic_telemetry_destinations` data source (Anthropic Terraform provider) has two nested attributes, `enabled` and `disabled`. Under `disabled` is a read-only `reason`, which shows whether a caller or the API disabled the telemetry destination and, when the API did, why. The nested attributes of `reason` are these:

```
items.state.disabled.reason.caller
items.state.disabled.reason.invalid_address
items.state.disabled.reason.redirect
items.state.disabled.reason.sustained_failure
```